**Q: If I switch off one of the browser tools in `configs`, I can delete its handling from my dispatcher entirely, right?**

You can drop the implementation, but keep a fallback. In the Claude Messages API client toolsets (`browser_toolset_20260801` and `computer_toolset_20260801`), a disabled member, meaning one tool in the set, is removed from the tools Claude receives:

```json
{
  "type": "browser_toolset_20260801",
  "configs": {
    "javascript_exec": { "enabled": false }
  }
}
```

Your application runs every member call, so it also has to deal with a call that names a disabled member. If a `tool_use` block for `javascript_exec` still arrives under this configuration, respond with an error `tool_result`.